The **Request higher limits** button opens the form for raising limits on Claude Models on Google Cloud (Anthropic managed). It is at the top right of the **Rate limits** page in the Claude Console. Fill in every field, put one address in **Contact email**, and click **Send request**. Anthropic Support reviews what was sent and answers at that address. An organization can submit once every 24 hours. The form can't be used by organizations that have HIPAA readiness, zero data retention (ZDR), or customer-managed encryption keys (CMEK).